**I build my system prompt with an f-string on every call. Is that bad for caching?**

It is if any interpolated value changes between calls. Prompt caching on the Claude API needs a byte-for-byte identical prefix, and a timestamp or request ID inside `system` breaks that. Cache diagnostics, which compares consecutive requests, typically reports this as `system_changed`. Turn the system prompt into a constant and put the changing value in the `user` message you're about to send. In Python:

```python
SYSTEM = "You are an AI assistant analyzing a large document. <document>...</document>"

messages.append(
    {"role": "user", "content": f"Request ID: {request_id}\n{user_message}"}
)
```

Pass `system=SYSTEM` unchanged on each call, and leave that user message exactly as sent when it becomes part of the history.